LEARNINGS.md in Anthropic's archived riv2025-long-horizon-coding-agent-demo repository offers three possible causes, none confirmed, for container logs that never reach CloudWatch. First, the container entrypoint does not wrap Python with `opentelemetry-instrument`, so auto-instrumentation of Python logging is never activated. Second, exporting logs may require the environment variable `OTEL_LOGS_EXPORTER=otlp`, which is not set by default. Third, the ADOT telemetry sidecar may forward only traces and metrics and leave Python logs behind.